**Q: How does a session started from a deployment know what to do first? And is there a limit on how much I can queue up?**

That's the job of `initial_events`, a required array in the body of Create Deployment (`POST /v1/deployments`), part of the Claude API's Managed Agents beta. The events you list there are sent to each session immediately after the session is created. The array must hold at least 1 event and no more than 50, so it can't be empty.

Three event types are accepted:

- `user.message` sends a user message to the session.
- `user.define_outcome` defines an outcome for the agent to work toward.
- `system.message` appends privileged context to the session's system context.